**To give a teammate the developer role, do I remove them and invite them again?**

*That's what I assumed, since I figured the role is fixed when they join. Using the Anthropic Python SDK.*

No removal is needed. The Admin API, which manages your Anthropic organization, changes an existing member's role in place. Pass the member's user ID and the new role to the update call:

```python
client.beta.organization.users.update("user_...", role="developer")
```

Removal is a separate operation, for when someone should leave the organization:

```python
client.beta.organization.users.remove("user_...")
```

Both methods take the user ID as the first argument, and you can read IDs from `client.beta.organization.users.list(limit=10)`. The calls need an SDK release from August 26, 2026 or later.